A neuroscience researcher on a pharmaceutical company's early discovery team wants to know which targets have the strongest evidence of association with Alzheimer's disease, and what kinds of evidence support them. Asking Claude "What are the top five targets associated with Alzheimer disease?" yields targets ordered by overall association score, with evidence split out over several data types, and the researcher can keep questioning both. The answer comes from the Open Targets Platform through the Open Targets connector.